**Glossary of labels seen while getting Enterprise Frontier Safeguards access**

The Claude Console and the Verification Portal (portal.anthropic.com) signal your status for Enterprise Frontier Safeguards (EFS), a beta feature of Claude Platform, through a handful of labels.

**Accept terms.** A button on the **Enterprise Frontier Safeguards** card of the Console's Programs page (platform.claude.com/settings/programs). When it is missing there, sign in to the portal, select the organization, and click **Accept terms**.

**Configure.** Shown beside EFS on the Programs page when the organization has access.

**Apply.** Appears on the portal's EFS card when the company still has to apply.

**View.** Appears on that card when an application was already submitted, so the next step is waiting for the decision.

**Internal use.** An answer to the portal's question about how an organization is used. It means that only your team uses Claude, for example for coding help.

**Customer use.** The other answer: people outside your business use your product or service. A free product counts, and so does one whose end users cannot prompt the model. The portal can ask this about your organization and linked ones before you accept the terms, along with whether each processes protected health information (PHI). The answer about use can take effect immediately.

**Change.** Found at the end of the portal's EFS page. Click it and answer the PHI question when a linked organization doesn't process PHI yet lacks EFS access. Ask your account team if **Change** or the question isn't there. One exception applies: with a Business Associate Agreement (BAA) and Legacy Zero Data Retention (ZDR), your current organization might already hold PHI, so don't answer **No** for it.